To maintain the lease on a self-hosted environment work item from the command line, send an empty POST to `api.anthropic.com` with `Content-Length: 0`, an API key as bearer token, a version header and the Managed Agents beta header:

```bash
curl https://api.anthropic.com/v1/environments/$ENVIRONMENT_ID/work/$WORK_ID/heartbeat \
    -X POST \
    -H 'Content-Length: 0' \
    -H 'anthropic-version: 2026-10-21' \
    -H 'anthropic-beta: managed-agents-2026-04-01' \
    -H "Authorization: Bearer $ANTHROPIC_API_KEY"
```

Sending it by hand is not required, since the pre-built environment worker of the SDKs and CLI does so automatically. This beta Claude API operation is Record Heartbeat.